**Which env vars tell Claude Code what my Foundry deployments are called?**

There is one variable per model family. For each Claude model you deployed on Microsoft Foundry, set the matching variable to the deployment name, which pins that model for Claude Code. With deployments named after their model IDs, Bash or Zsh looks like this:

```bash
export ANTHROPIC_DEFAULT_OPUS_MODEL='claude-opus-4-8'
export ANTHROPIC_DEFAULT_SONNET_MODEL='claude-sonnet-5'
export ANTHROPIC_DEFAULT_HAIKU_MODEL='claude-haiku-4-5'
```

The PowerShell equivalent:

```powershell
$env:ANTHROPIC_DEFAULT_OPUS_MODEL = "claude-opus-4-8"
$env:ANTHROPIC_DEFAULT_SONNET_MODEL = "claude-sonnet-5"
$env:ANTHROPIC_DEFAULT_HAIKU_MODEL = "claude-haiku-4-5"
```

The value is always the name of the deployment in Azure. These examples show model IDs only because the deployments carry those names, so substitute your own names if they differ.